# Design note: controlling the `command` plugin source in Claude Code

## Background

Claude Code has a plugin source called `command`, which installs a plugin by running a command that the marketplace declares, on the user's machine. The Boolean setting `disableCommandPluginSources` lets an organization block that source. It can be set only in managed settings and requires Claude Code v2.1.229 or later.

## Three states

- **`true`**: Claude Code doesn't run the marketplace-declared command and doesn't install or update command-sourced plugins. In terminal sessions it also stops loading the ones already installed.
- **`false`**: command-sourced plugins are explicitly allowed.
- **Unset (the default)**: Claude Code follows `allowManagedHooksOnly`, the managed key that runs only the hooks the organization deploys. An organization that restricts hook execution to managed settings therefore has command sources disabled as well.

The unset state depends on that one key. An application built on the Agent SDK that passes `disableAllHooks: true` in the `managedSettings` option does not, through that alone, disable command sources.

## Side effect on `headersHelper`

A marketplace can also have a `headersHelper` command. When this key blocks command sources, it blocks that command too, unless managed settings declare the marketplace. This part of the behavior requires Claude Code v2.1.238 or later.

## Decision

The organization in this note wants command sources blocked no matter how its hook policy changes later, so it sets the value explicitly in `managed-settings.json`:

```json
{
  "disableCommandPluginSources": true
}
```

Any marketplace whose `headersHelper` command must keep running has to be declared in managed settings.